**The object that comes back after deleting a file in the Claude API**

After a file is deleted through the Claude API, the response reports which file was removed and what kind of object was deleted. The removed file's ID arrives as a string in `id`. The kind of object appears in `type`, an optional field that defaults to `"file_deleted"` and takes no other value for a file deletion. Together these two fields form the `BetaDeletedFile` object, the return value of the Delete File endpoint (`DELETE /v1/files/{file_id}`) in the beta API reference.